**How to fine-tune Claude for legal summarization**

Fine-tuning trains Claude on a custom dataset built around your legal summarization needs, so that it adapts to your use case. It is currently offered only through Amazon Bedrock. The process has four steps.

**Step 1: Identify errors.** Gather cases in which Claude's summaries were inadequate. Look for summaries that omit critical legal details, that misread the context, or that use legal terminology inappropriately.

**Step 2: Curate a dataset.** Compile those problem cases into a dataset. Include the original legal documents together with summaries you have corrected. The corrected versions are how Claude learns the behavior you want.

**Step 3: Perform fine-tuning.** Retrain the model on the curated dataset. Retraining adjusts the model's weights and parameters, which helps Claude fit the particular requirements of your legal domain and summarize according to your standards.

**Step 4: Improve iteratively.** Keep watching the output as Claude goes on producing summaries. When you find new cases of underperformance, add them as examples and refine further.

As an illustration, suppose a reviewer finds a contract summary that leaves out the renewal clause. Noting that failure is step 1. Writing a summary that includes the clause and storing it beside the full contract is step 2. Once such pairs are assembled, step 3 uses them for retraining, and failures discovered afterward feed step 4.